The Bedrock SDK install commands, the ones documented for accessing Claude on Amazon Bedrock (`bedrock-runtime`), might have given you an earlier SDK version. With that version, you insert `user_profile_id`, the ID that attributes a request to an end customer, into the request body yourself. In Python, the addition is passed through `extra_body`:

```python
extra_body={"user_profile_id": "uprof_011CZkZCu8hGbp5mYRQgUmz9"}
```

Don't alter the other fields. The SDK reads `model` from the body to build the URL, and for streaming it also reads `stream: true`.